**Before I hand Claude a heavy data job through the code execution tool, what kind of machine does the code actually run on?**

The Claude API's code execution tool runs code server-side in an isolated container on Anthropic's infrastructure. The container has 1 CPU, 5 GiB of RAM and 5 GiB of disk. Its Python version is 3.11, and data science libraries such as pandas, numpy and scikit-learn come pre-installed.

Plan the job around those figures. The data Claude loads into memory has to fit within the 5 GiB of RAM, the files it stores have to fit on the 5 GiB disk, and the work runs on a single CPU.